**Briefing: human supervision of ABC Legal's agents**

**Summary.** The Claude Managed Agents at ABC Legal, a U.S. legal document delivery company, work under human supervision. As Anthropic's August 2026 customer story describes it, they post what they did or what they recommend to Slack, where employees respond with thread replies and emoji reactions.

**A public trail.** Hank, an internal code review agent, sends every review to a shared Slack channel. Each entry identifies the pull request and the counts the review produced, so the record of what Hank decided is public and searchable.

**Approval steps.**
- The AR-remittance agent in finance parses a remittance email and builds the NetSuite payment-application file. It posts the file to Slack for one-click approval and then imports it.
- The Service-Overdue-Nudger does the repetitive tier-1 first pass on operational backlogs. Its tiered daily outreach messages are drafts for a human to approve.
- The Attorney Coverage Agent checks attorneys' availability, emails them and reads their replies about availability and pricing. A coordinator confirms the hearing coverage.

**Recommendations, verdicts and flags.**
- Marketing's Google Ads analyst posts a weekly recommendation for the channel lead.
- A daily finance agent gives each engineering ticket a capitalize-or-expense verdict.
- The job-verification agent opens a court website in a browser for every incoming job and confirms that the hearing or case is filed appropriately and is occurring on the stated date. It then adjusts the job and flags jurisdictions, courts and statute-of-limitations timeframes.

**A measured comparison with people.** Charvis, a review agent in operations, checks completed service jobs. At the time of the story it agreed with the compliance team about 98% of the time.